Chat and Cowork unified is the admin-settings name for the new unified Claude experience, which merges chat and Cowork into one conversation and is offered on Enterprise plans. In existing organizations the setting is off by default, and it turns on by default on November 16, 2026. It isn't available yet for organizations that use zero data retention (ZDR), the HIPAA-ready configuration, or customer-managed encryption keys (CMEK).